A question about shortages or low stock, an analysis of costs or inventory, or a report on shipments or traceability can all depend on data in a connected MRPeasy manufacturing ERP account. So can work on purchase orders, manufacturing orders and customer orders. For any such question, analysis or report, the MRPeasy plugin in the Claude plugin marketplace provides the component named mrpeasy-data.